**Briefing for security and risk leaders: what "Zero Trust for AI agents" contains**

*Publisher and date.* Anthropic released "Zero Trust for AI agents" on May 27, 2026, in association with its Claude Security product.

*Purpose.* The guide gives security and risk leaders a practical framework for deploying autonomous AI agents in the enterprise. Its scope has three parts: the new threat landscape, a tiered Zero Trust architecture, and defensive operations built for AI-accelerated attacks.

*Core principle.* Anthropic defines Zero Trust as "trust nothing, verify everything, and assume breach has already occurred" and describes it as a proven foundation for security leaders. It adds that the principles need new shape for agentic systems, and names four adaptations: identities should be cryptographically rooted, permissions should be scoped per task, memory should be protected against poisoning, and defensive operations should run at the speed of autonomous attackers.

*Maturity model.* The framework has three tiers, called Foundation, Advanced, and Optimized. They are mapped to an organization's maturity and its tolerance for risk.

*Implementation.* An eight-phase workflow covers identity, access scoping, sandboxing, input and output controls, and memory safeguards.

*Operations and regulation.* The guide explains how to run agentic security operations, which Anthropic calls Agentic SOAR, fast enough to contend with attackers accelerated by AI. It also addresses compliance alignment for regulated industries, with healthcare, finance, and government among those named.